The signaling `message` handler in the Zoom plugin's low-level RTMS connection example (Anthropic's knowledge-work-plugins repository) parses each message as JSON and reacts to two types:

```javascript
switch (msg.msg_type) {
  case 2:  // Handshake response
    connectMediaServer(msg.media_server_url);
    break;
  case 12:  // Keep alive request
    signalingWs.send(JSON.stringify({ msg_type: 13, timestamp: msg.timestamp }));
    break;
}
```

A handshake response triggers the connection to the media server, and a keep-alive request is answered with type 13 and the same timestamp. Reconnection is not implemented, so the app must add that logic in the `close` handler.